A maintainer has a contributor's notebook to review and asks Claude to audit it. He wonders what kinds of recurring mistakes the review will look for, and what it measures them against.

In Anthropic's claude-cookbooks repository, the cookbook-audit skill applies whenever a notebook review or audit is requested. It tells Claude to flag common anti-patterns, meaning recurring bad habits, in four areas: the introduction, the setup, the code presentation and the conclusion. Examples include leading with machinery in the introduction, noisy pip install output in the setup, code blocks without explanatory text before them, and generic summaries at the end. For detailed good and bad examples, the skill refers Claude to `style_guide.md`, which it must always read first, before conducting an audit, because that file holds the canonical templates.